An instruction that should apply to the weekday Slack brief only for a limited time can be given an end date in Anthropic's daily-brief quickstart. The user writes the word `until`, a date, a colon and then the instruction, as in the template's example `until 2026-10-01: <rule>`. Once that date has passed, the agent drops the instruction. Entries of this kind go under the Temporary rules heading of the agent's preferences file.